Legacy but still supported describes the Usage and Cost API for Claude Console organizations. It consists of `/v1/organizations/usage_report/messages` and `/v1/organizations/cost_report`. Anthropic directs new integrations to the Usage and Cost Analytics API instead. That API is in beta and reports usage and cost with more grouping and filtering dimensions. An integration that already calls the two legacy endpoints has a migration path to it.